Four kinds of trouble are covered for developers whose macOS app uses the Zoom Video SDK: a session that fails to join, a camera, mic or share that is unavailable, rendering or participant state that does not match, and problems with frameworks or loading. This list comes from the "macOS Common Issues" guide at `skills/video-sdk/macos/troubleshooting/common-issues.md` in the Zoom plugin, which sits in the `partner-built/zoom-plugin` directory of Anthropic's `knowledge-work-plugins` repository on GitHub.